Claude Community Ambassadors, the local community leaders in Anthropic's program of that name, belong to a private Slack. Its members are fellow Ambassadors and the Anthropic team. In that Slack, Ambassadors share what is working in their city and help shape how the program grows, a benefit that Anthropic labels "Connect and contribute."